Helena, a security lead at an engineering consultancy, assumed that saving rules in the Enterprise Admin Console bound every laptop. Then she watched a contractor use Claude Code with a personal API key, unaffected by any of those rules.

That is expected. Claude Code applies console settings when a developer signs in to the organization, and these settings are a client-side control, not a security boundary. The console alone can't require the sign-in. Someone who signs out, or never signs in, can keep using Claude Code in the terminal and in VS Code with their own provider, Claude login, or API key, and none of the console settings apply there. To require the sign-in, Helena needs a small managed settings file on the computer with `enforceAnthropicSignIn`, which must not be set on computers that also run Claude Desktop on the organization's provider.